Greg owns a bike shop and has posted steadily since spring, yet he cannot say which posts drew attention or whether summer went better than spring. The `antwork-analytics` skill in the Antwork plugin for Claude fits his questions. According to the Claude marketplace listing, the skill is for users who want to understand how their social content is performing through Antwork. The uses it names include pulling engagement metrics, ranking top posts, spotting per-platform trends and comparing time periods. Greg's question about his best posts is a ranking of top posts. His spring-versus-summer question is a comparison of time periods, and any difference between his networks would come under per-platform trends.